**If I give Claude Opus 5.5 a tool to spawn helpers, it will use them constantly, won't it?**

*I was reading Anthropic's team results in the elapsed-time tests as evidence about parallel agents.*

In those tests it hardly used them. The team was a Claude Opus 5.5 lead agent at `medium` effort on the Claude API, able to start helper agents of the same model through a tool, with no cap on how many. Without the time changes (a "time matters" sentence and an elapsed-time clock), the lead started a helper in 5 of 300 attempts on the DRACO research benchmark, 13 of 1,479 on Humanity's Last Exam, and none of 280 on the physics set.

Read the team figures as mostly the lead working alone, under the team's own instructions and tools.